**Letting Claude Tag sessions make requests with a credential**

For Claude Tag sessions to send requests that carry a credential, the credential is stored on the Bundle those sessions use. Claude Tag then puts it on requests to the credential's hosts and paths, and every HTTP method is open to those sessions. Claude's fetch tool is not covered in an Anthropic-hosted environment, and neither are GitHub API requests or Git operations on GitHub. The beta API endpoint that stores the credential is Create Bundle Credential:

```
POST /v1/organizations/claude_tag/bundles/{bundle_id}/credentials
```